**Q: I'm just getting started with the Zoom plugin for Claude and I'm curious what the whiteboard side can do. How many tools does Zoom's Whiteboard MCP server have, and what are they called?**

Eight, according to the Whiteboard MCP tools reference in the Zoom plugin, a partner-built plugin in Anthropic's knowledge-work-plugins repository. The Zoom Whiteboard MCP server exposes these tools:

- `create_a_whiteboard_for_brainstorming`
- `list_whiteboards`
- `create_a_whiteboard`
- `get_a_whiteboard`
- `create_a_whiteboard_by_script`
- `update_a_whiteboard_metadata`
- `create_a_whiteboard_for_meeting_summary`
- `create_a_whiteboard_for_strategy_analysis`

Five of them create whiteboards, one updates whiteboard metadata, and two read whiteboards. The plugin describes the list as the current `tools/list` result from `https://mcp-us.zoom.us/mcp/whiteboard/streamable`.